Inheriting a golf club's tee-time assistant, a C# developer finds that every PDF upload to Claude carries the string `files-api-2025-04-14`, and that the Anthropic package hasn't been updated in a long while. Is the string still required?

It isn't, once the SDK is recent enough. That string is the old beta header of the Files API, Claude's feature for uploading files and referencing them by ID. The Files API has left beta, and older code should move off the header. Calling `client.Files` with no beta header requires Anthropic C# SDK 12.41.0 or later, so the package upgrade comes first.

```csharp
AnthropicClient client = new();

FileMetadata meta = await client.Files.Upload(new FileUploadParams
{
    File = new BinaryContent
    {
        Stream = File.OpenRead("course-rules.pdf"),
        FileName = "course-rules.pdf",
        ContentType = new("application/pdf"),
    },
});
```

One difference shows up in results: without the header, `ExpiresAt` is `null` for a file with no expiry, while requests sending the header get it back only when set.